**I'm curious how Humach's AI push started. Who at the company saw the need, and what were they hoping to fix?**

Bruce Sharpe, Chief Product Officer at Humach, recognized that the company's customer experience (CX) operations needed to change. He saw two needs: introducing real-time insights into customer interactions and enhancing Humach's digital agent layer. The goal was to manage repetitive requests and empower customers to serve themselves. According to the Claude customer case study on Humach, the company wanted to modernize and future-proof its business for a digital, AI-driven landscape, and it went on to use Claude in Amazon Bedrock.